For a quarterly report, the engineering manager of a wedding-planning assistant wants one line per workspace answering whether anyone at Anthropic accessed its data. The company has workspaces on Claude Platform and on Claude Platform on AWS.

Access Transparency supplies that record. It logs access to your data by Anthropic personnel, for everything that it covers. Recording starts within 2 hours after it turns on, and an event reaches the Activity Feed within 2 business days of the access it describes.

Two limits shape the report. On Claude Platform, Access Transparency has no record for data in customer-owned storage, which is the storage that Enterprise Frontier Safeguards (EFS, in beta) requires, so the report can't draw on it for data in such a bucket. On Claude Platform on AWS, Access Transparency turns on for one workspace at a time, so the manager should check each workspace separately.